Making AI work "more human-focused rather than result-focused" is how one nonprofit IT manager described a shift in perspective that came from a single change of task. The change was "from writing a risk assessment with AI to writing feedback on a risk assessment," so that a custom Claude skill commented on a site director's draft and left the authorship with the director. The manager who called this reframing a significant moment was Regan Marshall of YMCA South Australia, quoted in Anthropic's customer case study.